**The `session.files_synced` event in self-hosted Claude Managed Agents**

Outputs are the files that an agent writes under `/mnt/session/outputs` in its sandbox. A self-hosted Claude Managed Agents server copies them out so that clients can download them, and it marks the end of a turn's copying with a `session.files_synced` event. Like other file events, it is a preview feature that is subject to change, and it requires `self-hosted-files-2026-12-09` in the `anthropic-beta` header.

A client detects the event by polling. It asks for the single most recent event among two types, `user.tool_result` and `session.files_synced`. While the last tool result comes back, the sync hasn't been reported. In the Python SDK, with `client` pointed at the server, one check looks like this:

```python
# The SDK has no type for session.files_synced
event_types: list = ["user.tool_result", "session.files_synced"]
events = client.beta.sessions.events.list(
    session_id,
    types=event_types,
    order="desc",
    limit=1,
    betas=["managed-agents-2026-04-01", "self-hosted-files-2026-12-09"],
)
synced = events.data and events.data[0].type == "session.files_synced"
```

Polling must be bounded. When a turn leaves its outputs unchanged, no event is sent, and an unlimited loop would never finish. Sixty checks spaced 5 seconds apart give a limit of 5 minutes.

Reaching that limit is ambiguous. The turn may have changed nothing, or the server may still be copying. A client in this position should confirm that it holds every file before it deletes the session.

Confirming this means reading the session's file list with care. The list includes the client's own uploads, which aren't downloadable, so not every entry is an output. Names aren't unique either, which makes the file ID the right name for each saved copy.